**Decision guide: 5-minute or 1-hour cache TTL on the Claude API**

A prompt cache entry on the Claude API holds a reusable prompt prefix and expires after its TTL (time to live): 5 minutes by default, or 1 hour with `"ttl": "1h"` in `cache_control`. To choose, take the requests that share one prefix and measure the time from the start of one to the start of the next.

| Gap between request starts | Choice | Reason |
|---|---|---|
| Less than 5 minutes | 5-minute TTL | Every request renews the entry |
| 5 to 60 minutes | 1-hour TTL | The 2× write price is recovered only here |
| More than 60 minutes | Neither directly | The entry expires under both TTLs |

**Do your gaps fall in the middle row?** Typical cases are a chat user who answers 20 minutes later, an agent that leaves for a side-task, and a generation that lasts beyond 5 minutes between reads. A 5-minute entry would have lapsed, while a 1-hour entry is still readable.

**Are they longer than an hour?** Two options remain. You can pre-warm the cache on a schedule, sending requests that keep the prefix cached ahead of real traffic, or you can accept a cold miss on the next request.

**Which model is serving the traffic?** The middle row has an exception on Claude Fable 5.2, Claude Fable 5.1, Claude Mythos 5.2 and Claude Mythos 5.1. Reads on these models cost 0.025× the base input price, which is close to free and makes a miss far costlier relative to a hit. There it is usually cheaper to stay on the 5-minute TTL and send a keep-alive, a repeat of the previous request with `max_tokens: 0` shortly before expiry. The advantage holds unless pauses regularly approach an hour.